**One of the sites my agent needs has accented letters in its domain name. How do I enter it in a Claude Managed Agents web tool list?**

Write it in its `xn--` (Punycode) form. The `allowed_domains` and `blocked_domains` lists on `web_search` and `web_fetch` don't accept non-ASCII characters, so an internationalized domain name has to be converted first.

Each entry in Managed Agents (beta header `managed-agents-2026-04-01`) must be a registrable domain name, or a subdomain of one, written as a plain hostname. The permitted characters are ASCII letters, digits, hyphens, underscores, and dots. A single trailing `/` is ignored, so `example.com/` is read as `example.com`. Only `web_search` entries may add a path suffix. A format violation returns a 400 `invalid_request_error`.